**The web search tool in the Messages API**

Claude answers from what it learned in training. Anything that happened after that training, and anything that was never part of it, is outside what Claude knows, so someone has to look those facts up. The web search tool in the Messages API moves that work to Claude: it searches the web while it works on the request and answers from what it finds.

Web search is a *server tool*, meaning that it runs on Anthropic's infrastructure. The developer writes no handler for it and sends back no `tool_result`.

Turning it on takes one entry in the request's `tools` list:

```json
{
  "type": "web_search_20260209",
  "name": "web_search"
}
```

The two fields do different jobs. `name` is always `web_search`. `type` picks the version of the tool. The value shown here, `web_search_20260209`, is the one used in a Claude Academy demo recorded in September 2026 on Claude Sonnet 5 (`claude-sonnet-5`). The tool reference lists the current versions, so the `type` value should be copied from there.

The version matters because of a feature called *dynamic filtering*. With dynamic filtering, Claude runs code that filters the search results, and only the relevant content reaches the context window. Search-heavy requests use fewer tokens as a result. On Claude 4.6 and later models, dynamic filtering is the default for `web_search_20260209` and later versions of the tool. Both conditions are part of that default: the model generation and the tool version.